A skeptical reader of a probability-of-technical-success forecast would want its headline claims verified, and that test decides what gets extracted from a Clinical Trial Forecast report. Recommendations all qualify. So do bottom-line, summary and thesis bullets, issue headings that state a fact, and numbers on which an estimate or recommendation rests. When the report includes a model, each stated simulation parameter value is taken together with its justification. These instructions to Claude form the claim-extraction prompt of the skill, published in Anthropic's anthropics/life-sciences repository.